Is schema enforcement on Claude's tool inputs covered by zero data retention with no strings attached? It is eligible, but with a qualification. Restrictions apply to Covered Models, so the eligibility should not be read as unconditional for every model. Anthropic records this status as "Eligible (qualified)" for strict tool use, the Claude API feature that a developer enables by putting `strict: true` on a tool definition.